**Q: Thinking display setting in the Anthropic Python SDK: beta or GA?**

It is generally available (GA). The Anthropic Python SDK made the thinking display setting GA in version 0.85.0, released on 2026-03-16. Version 0.84.0 (2026-02-25) and earlier releases predate that change, so a project that relies on the GA setting needs at least 0.85.0.

The GA status does not extend to every display mode added since then. Version 1.1.0 of the Python SDK, released on 2026-08-26, added an `updates` thinking display mode, and that mode was labeled beta in that release.